Fatima is building an internal form so that colleagues at her publishing house can register receivers for Claude API organization events. She has to decide which inputs to mark as mandatory.

The form calls `POST /v1/organizations/webhooks`, the beta operation that creates an organization webhook endpoint. Two body fields are required. `enabled_events` lists the event types to deliver and must contain at least one. `url` is the HTTPS URL that deliveries are sent to, with a minimum length of 1. Two are optional: `name`, a short label, and `description`, notes about the endpoint. A minimal body is:

```json
{
  "enabled_events": ["external_storage.failed"],
  "url": "https://example.com/anthropic-webhooks"
}
```

Requests need `anthropic-beta: webhooks-2026-10-07` and return `404` until Anthropic turns the feature on for the organization. Organizations with HIPAA readiness enabled cannot use it.